**`forceLoginMethod` and `forceLoginGatewayUrl` after a Claude for Government sign-in**

`forceLoginMethod` and `forceLoginGatewayUrl` are the sign-in keys in Claude Code's managed settings, the administrator-placed settings on each device:

```json
{
  "forceLoginMethod": "gateway",
  "forceLoginGatewayUrl": "https://<claude-for-government-host>/gateway-api"
}
```

Claude Code keeps reading both keys from the device even after a Claude for Government gateway sign-in replaces the rest of the local policy with the organization's settings. Two other groups of values also remain in use: `env` variables that the organization's settings leave unset, and the keys Claude Code reads from every admin source. In Claude for Government, Claude Code is in early access.